The response after a mixed `tool_use` stop picks up Claude's unfinished turn in the Claude Messages API. A mixed stop pairs client tool calls, which your code runs, with a waiting server tool such as web search. Once your `tool_result` blocks arrive, the API adds them to the turn, runs the server tool, and continues. If Claude called that server tool directly, the new `content` opens with its result block. Later requests keep the first response, your `tool_result` message, and the next response as three separate messages in that order.